**I assumed all Claude Desktop on 3P traffic was HTTPS. Do plugin updates use another port?**

They can. For automatic plugin updates in Claude Desktop on third-party (3P), Claude Code connects to a Git host, and the address of the marketplace or plugin decides how:

* An address beginning with `https://` is reached over HTTPS.
* An address beginning with `git@` is reached over SSH, on port 22.

Look at the address of each marketplace that has auto-update on and of its plugins, and open port 22 to the Git host for the `git@` ones. A plugin that's listed only by a GitHub `owner/repo` name also updates over SSH. If a host is blocked, sessions still start, and a plugin that can't be fetched keeps its installed version.